A debugging agent on the Claude API has to search the frontend, backend and database logs, and no search relies on another. Issuing each as its own request, all at once, means the slowest search alone sets the wait, and each request returns just what it found. The bill may rise, since every request reads a separate context and simultaneous requests get no shared prompt cache. Requests used in this way are called subagents.